**Tagging a product catalog overnight**

An online furniture store wants Claude to write tags for every item in its catalog. The developer has a script that loops through the products, sends one Messages API request, waits for the answer and moves on. Nobody needs the tags immediately, yet every request is billed at the standard price.

Batch processing on Claude Platform suits this job. It takes many Messages API requests together in one batch and processes them asynchronously, so the script submits the work without waiting on each reply in turn. The price is half the standard price. The developer builds one Messages API request per product, submits them as a batch, and picks up the tags after processing. The store's live chat, where a shopper is waiting for a reply, is a poor match for asynchronous handling.